# Change review: cleaning up after Claude for Government Web

**Proposed change.** Claude for Government Web is retired, and the agency now uses Claude Desktop connected to Claude for Government. The ticket proposes deleting the web app's application from the identity provider, leaving the SIEM (log collection) integration untouched, and assuming that administrator roles moved over.

**Finding 1: deleting the application could lock everyone out.** Open the Identity and access page and read the **Redirect URI / ACS URL** on the **Single sign-on** card. If that value appears in the web app's application, Claude for Government signs people in through it. Deleting the application would then stop single sign-on for everyone, and removing individual users from it can stop single sign-on for those users. Attach the result of this check before the deletion is approved.

**Finding 2: the SIEM integration can't stay as it is.** The web app's Compliance API key doesn't carry over. A new key has to be created in the Claude for Government admin portal, and the tool has to point at the new address. On the old address it misses new events and may show no error, so a quiet tool proves nothing. Review its configuration too, since event types and request parameters aren't the same as the web app's.

**Finding 3: roles didn't migrate.** Neither roles nor administrative settings are copied from the web app. Administrators set up the admin portal themselves, beginning with the setup wizard.

**Correction to the ticket's description.** It says users have lost their web app history. They can't open the web app, but they can still run the Claude for Government Web import to copy their data into Claude Desktop.